**How do I toggle one built-in tool at a time on a Claude Managed Agent? Mine has to read live prices.**

Use the `configs` array on the agent's `agent_toolset_20260401` entry. Each item names a tool and sets `enabled`, so `{ name: "web_fetch", enabled: false }` switches that tool off. Live prices need both web tools on. In the TypeScript SDK, this entry goes in the `tools` array of `client.beta.agents.create`:

```typescript
{
  type: "agent_toolset_20260401",
  default_config: { enabled: true, permission_policy: { type: "auto" } },
  configs: [
    { name: "web_fetch", enabled: true },
    { name: "web_search", enabled: true },
  ],
}
```

Check the environment too. Under `limited` networking, these tools reach only hosts in `allowed_hosts`, so list the pricing sites there, or they return nothing. A listed host is also open to the sandbox.